A floor-planning app needs an agent that slides a sofa across a room and also traces an L-shaped wall with the mouse button held down through a corner.

Claude's computer use toolset, `computer_toolset_20260801`, handles the two jobs with different member tools. For the sofa, `left_click_drag` presses at `start_coordinate`, drags to `coordinate`, and releases, with optional modifier keys in `text`:

```json
{
  "type": "tool_use",
  "id": "toolu_01Ed6j9VnA3yPw5rB8cQ2gSe",
  "name": "left_click_drag",
  "toolset_name": "computer",
  "input": {
    "start_coordinate": [200, 300],
    "coordinate": [600, 300]
  }
}
```

For drags that this member can't express, there are `left_mouse_down` and `left_mouse_up`. Both take an empty input, `{}`, and press or release the left button at the current cursor position, so `mouse_move` places the cursor first. The wall becomes a move, a press, two more moves, and a release.